**Q: When my Go handler does the usual thing and returns a non-nil error, what does Claude receive? And can I reword it on the way out?**

Claude receives a tool result flagged `is_error: true`. The Claude Go SDK's tool runner (beta), which calls your handlers when Claude requests a tool, performs that conversion internally. Intercepting the error between the handler and Claude is not currently supported in Go, so you can't rewrite it after it has been returned.

Rewording has to happen earlier. Check the error within the handler itself, build a result containing the text you want Claude to read, and return that result in place of the error. For a database lookup tool, that could mean returning a short text result saying the lookup timed out instead of passing the driver's error up to the runner.